**I'm new to AWS and getting "Permission denied" when Zoom tries to use my bucket for Video SDK recordings. What did I miss?**

S3 permissions are missing. For Zoom Video SDK BYOS (Bring Your Own Storage), which saves cloud recordings directly to your Amazon S3 bucket, the BYOS guide in the partner-built Zoom plugin of Anthropic's knowledge-work-plugins repository traces "Permission denied" to missing S3 permissions. Its fix is to check that your IAM policy, the AWS document listing what is allowed, has all required actions. The guide's policy for Cross Account Access allows `s3:ListBucket` and `s3:GetBucketLocation` on `arn:aws:s3:::your_bucket_name`, and `s3:GetObject`, `s3:PutObject` and `s3:DeleteObject` on `arn:aws:s3:::your_bucket_name/*`. Compare your policy against those five actions.